An IT administrator at a community college has been asked to post system notices into Zoom chat, and she can't tell which of Zoom's two messaging interfaces fits.

The decision tree in the API Selection Guide, from the team-chat skill of the partner-built Zoom plugin in anthropics/knowledge-work-plugins, settles it with three questions asked in order. First, are rich interactive messages needed? If yes, use the Chatbot API, which sends messages as a bot. If not, are webhooks needed, for slash commands or button clicks? If yes, the Chatbot API is again the choice. If not, should messages appear as the user? A yes leads to the Team Chat API, which posts as an authenticated user, and a no leads to the Chatbot API.

Her notices are plain text with nothing to click, so the third question decides. Posted under her name, they use the Team Chat API; otherwise, the Chatbot API.